**Q: I'm new to voice agents. I want mine to book appointments and hand callers over to someone else when needed. Can Claude set that up through Vapi MCP?**

Both tasks fall within what the connector covers. Vapi voice agents use tools during calls, and the Vapi MCP connector from the Claude marketplace lets Claude create and edit those tools in your Vapi account. The listing gives booking, lookups and call transfers as examples.

The word "tool" has two meanings here. One is the tools your voice agent uses while it is on a call. The other is the connector's own tools, which Claude uses to work in Vapi. For managing agent tools, the connector's tools include `create_tool` and `get_tool`.